Hannah is a bootcamp student in her first week with Claude Code. She has configured nothing, yet Claude passes parts of her requests to other agents, and she wonders whether they can do things she hasn't allowed.

She is seeing built-in subagents, specialized assistants that ship with Claude Code. Claude uses them automatically when appropriate, and they are registered by default in interactive sessions. The set includes Explore for searching and analyzing codebases, Plan for designing an implementation in plan mode, and general-purpose for complex multi-step tasks. There are also helpers named claude, statusline-setup, claude-code-guide, and web-fetch.

On her worry, each built-in subagent inherits the parent conversation's permission rules, and most run with a restricted tool set. If Hannah wants fewer of them, she can restrict them with a deny rule or an environment variable.